Marcus builds a terminal agent with a shell tool. During testing, a set of instructions downloaded from a server told the model to run a bundled cleanup script, and it ran with no prompt. He had only blocked scripts declared in the file's header.

The "no implicit local execution" rule in SEP-2640, the Model Context Protocol (MCP) Skills Extension (created 2026-04-23, Final), covers this gap. Skills are directories with a `SKILL.md` of instructions, and content from an MCP-served skill MUST NOT cause code execution on the host application's side without explicit per-skill user approval.

Two paths need handling. Declarative fields the host parses, such as hooks and frontmatter scripts, MUST be ignored or approval-gated. Code-execution tool calls issued while the model is acting on an MCP-served skill MUST pass the same gate, whether they run a bundled script or an arbitrary command the skill specifies.